Before tool results or a new question go out to the Claude API, a Go program records the response it just received in its `[]anthropic.MessageParam` history. The next user message is added after that entry, and the whole slice is resent. In the Anthropic Go SDK, both ordinary multi-turn chats and tool-calling loops perform this recording step by calling `message.ToParam()`.

```go
messages = append(messages, message.ToParam())

// in a tool-calling loop, the next user message holds the results
messages = append(messages, anthropic.NewUserMessage(toolResults...))
```